`initial_events` is an optional array on the session create request in Claude Managed Agents (beta). It lists events to send to the session, an agent instance within an environment, at the moment of creation. The events are processed in order, and the array holds a maximum of 50. Two event types are supported, `user.message` and `user.define_outcome`, and no other type is accepted.